**Letting a CI/CD platform, cloud provider or web IDE call the Claude API**

Running Claude API calls from an outside platform, such as a CI/CD service, a cloud provider or a web-based IDE, means extending trust to whoever builds that platform, because its developer gains access to the Claude Console account. The first step is therefore to judge the provider's reputation and withhold the credential if there is doubt. The second is to choose the right storage: code and configuration files are the wrong place. The platform should receive the Claude API key only as an encrypted secret.